Someone who has organized content in Airtable and wants to build a landing page from it in Claude can feed that content in as input to the task. This landing page scenario is the example chosen by the Claude marketplace listing for the Airtable connector, and it illustrates a broader use: drawing on Airtable data as material for the work a user is doing in Claude.